An esports tournament organizer's developer spends an afternoon trying to scrub an organization ID out of Helm's release history. The namespace that connects Claude to the bracket MCP server still has none of the team's usual Secret protections.

The effort belongs on the namespace. In a programmatic-access install of the Helm chart for MCP tunnels (Claude Platform, research preview), the `api.wif.*` values, such as `api.wif.federationRuleId` and `api.wif.organizationId`, are identifiers and not secrets. Storing them in Helm release-history Secrets is not a risk.

The sensitive data at rest is the `mcp-tunnel` Secret that the chart's setup component creates. It holds the tunnel token and the TLS private keys. The developer leaves the release history alone and applies the organization's standard practices for protecting Kubernetes Secrets to the namespace that contains this Secret.